Some Enterprise Frontier Safeguards (EFS) features might still be operating for a customer even though a platform on Claude Platform has removed the eligibility mark from the user profile. The sign is a status field that hasn't emptied 10 minutes after the removal, and the response is to get in touch with the platform's Anthropic account team. A customer whose own application Anthropic approved can also show a kept or regained value. The status field in question is `programs.efs`, or `Programs.Efs` for C# and Go.